Claude's access to a user's data in Leadfeeder, the service that shows which companies visit a website and how well they fit the ideal customer, comes through a component bundled with the Leadfeeder plugin on the Claude marketplace. This component is the Leadfeeder connector. The plugin therefore holds more than its six skills, since the connector is included as well.